**NoCredentialsError on Amazon Bedrock**

`NoCredentialsError` is the error that stops a first request to Claude on Amazon Bedrock when no AWS credentials have been set up. It happens because the Bedrock Runtime client, created in Python with boto3, signs every request with your AWS credentials. To avoid it, install the AWS CLI and configure credentials before making any call. One way is this command, and the AWS guide to CLI credentials describes other options:

```
aws configure
```